**The API accepts my empty assistant message, so why filter it?**

*We keep history append-only. An empty response from Claude followed by the tool's late result goes through without any error. Dropping it seems like pointless extra code.*

The problem is in how Claude may react, not in validation. With async tools, the Claude Messages API does accept an empty response (one whose `content` has no blocks) in `messages` with the late `tool_result` after it. However, Claude might then call `wait`, the tool it uses to hold for a pending result, and not report the result you just delivered. Your user would hear nothing about a finished job.

Make an exception to the append-only rule: check each response before storing it, and leave empty ones out of `messages`.